**Q: I'm about to run the Bedrock wizard in Claude Code. Do I need to dig up an access key and secret first, or will it take something else?**

An access key and secret is only one of the choices. The Claude Code wizard for Amazon Bedrock lets you authenticate to AWS in four ways: with an AWS profile that it detects from your `~/.aws` directory, with an Amazon Bedrock API key (a bearer token that works only for Amazon Bedrock), with an access key and secret, or with credentials that are already in your environment.

If you already have a profile in `~/.aws`, you can pick that. AWS warns against using an IAM user's access keys when you develop purpose-built software or work with real data.